Every Monday, someone at a farming cooperative pastes a list of the company's Claude add-ons into the staff newsletter, and the recent ones keep getting missed. A developer offers to script it in Python and starts drafting a loop to chase page tokens.

The Python SDK makes that loop unnecessary. With an Enterprise Admin API key holding `read:plugins` in `ANTHROPIC_API_KEY`, the Plugins API (Claude Enterprise organizations only) is called like this:

```python
client = anthropic.Anthropic()

plugins = client.organization.plugins.list(owner_type="organization", limit=20)

for plugin in plugins:
    print(f"{plugin.id}: {plugin.name}")
```

`owner_type="organization"` returns the plugins in the organization's own marketplaces, the containers that hold plugins, and they arrive newest first. Iterating fetches further pages automatically, so `limit=20` sets the page size and not the total printed.